To turn down a pending request for a higher spend limit through the Claude API, take the request's string ID, put it in the `spend_limit_increase_request_id` position of the path below, and send the call as a POST. The path sits under `/v1/organizations/spend_limit_increase_requests/` and ends in `/deny`. This operation belongs to the beta organization API and is named Deny Spend Limit Increase Request.

```
POST /v1/organizations/spend_limit_increase_requests/{spend_limit_increase_request_id}/deny
```